Suppose a developer building a browser agent on the Claude API tries to set a prompt caching breakpoint on one member of the browser use toolset, inside that member's `configs` entry. The marker isn't accepted there, since all members load together as a single definition. The computer use toolset works the same way. For both, the breakpoint comes after the toolset's definition, and the way to request it is `cache_control` on the toolset entry itself.